After a spreadsheet-cleanup agent finished a school district's bus-route file, the developer wanted a short list of the actions it took and what came back from each. Her script fetched everything, then discarded chat replies and status changes with a chain of `if` checks.

Claude Managed Agents (beta) can narrow the history in the request itself. Listing a session's past events accepts a `types` filter, which returns only the event types named. For tool activity, name `agent.tool_use` for the calls and `agent.tool_result` for their results. In the Python SDK:

```python
events = client.beta.sessions.events.list(
    session.id,
    types=["agent.tool_use", "agent.tool_result"],
)
for event in events.data:
    print(f"[{event.type}] {event.processed_at}")
```

The loop over `events.data` now sees only those two types, so the `if` checks can go. Leaving out `types` returns the session's full event history instead.